**Q: I use Google Voice for nearly every signup. Will it work for verifying a Claude account? If not, I also have a landline.**

Neither will work. Phone verification for a Claude account does not accept Google Voice numbers, VoIP (internet-based calling) numbers, phone numbers created using apps, or landlines. Any other number that can't receive text messages is excluded too, since the verification code arrives by text. There is a geographic limit as well: at this time, only phone numbers from Claude's supported locations are accepted. You need a number from a supported location that receives texts and falls outside those excluded types.